Six acquisitions in the payments sector sit in a junior banker's notes, each written up differently, and his associate wants them in one consistent grid. The competitive-analysis skill of the Market Researcher plugin, in Anthropic's anthropics/financial-services repository, supplies a template for this in references/schemas.md: the M&A transaction table.

It has six columns. Acquirer and Target name the two companies, Date is written as MMM YYYY, Deal Value as $X.XB, Multiple holds the valuation multiple, and Rationale gives the strategic logic of the deal.

```
| Acquirer | Target | Date | Deal Value | Multiple | Rationale |
|---|---|---|---|---|---|
| Company A | Company B | MMM YYYY | $X.XB | X.Xx EV/Rev | [Strategic logic] |
```

He gives each acquisition one row, so every deal shows its month and year, a value in billions of dollars, and the reason behind it.